**Design note: a runbook for cloud accounts after they are linked**

This note proposes what an operations runbook should record once an AWS account or Google Cloud project is linked to our Anthropic organization in Anthropic's Verification Portal. A status of **Linked** doesn't always mean that the work is finished, so the runbook tracks follow-ups by the reason for linking.

**Follow-up for the Cyber Verification Program.** On an AWS account or a Google Cloud project, linking leaves a further step for this program. Someone has to turn on program access for the linked account, and the runbook assigns that task an owner.

**Follow-up for user profile IDs.** When the purpose of the link is to send user profile IDs, our Anthropic account team needs to hear from us. The runbook includes a message that names each account or project we linked.

**Handling of verification access.** During setup, a cloud admin granted Anthropic limited access: on AWS, a role named `AnthropicVerification` that can only read its own definition, and on Google Cloud, read-only access to the project's basic details and IAM policy. We are free to withdraw it at any time, and the portal gives the procedure on the account's page under **How to revoke**. The runbook notes two effects for whoever considers doing so. The account remains linked afterward. We also lose the ability to refresh the linked AWS account or Google Cloud project until an admin restores the access.